A stargazing-trip planner tags every Claude API request with the member's customer ID. Its removal job deletes the record at once and leaves the request code to catch up later. That order is backward for a user profile, the `uprof_` record kept for each end customer on Claude Platform.

Traffic moves first, and the permanent `DELETE /v1/user_profiles/{id}` comes last. When a member leaves, stop sending the user profile's ID on their requests, then delete the profile. When a member asks for erasure but keeps using the planner, create a new user profile, switch their requests to its ID, and then delete the old one.

The second path has a precondition for some businesses. If you offer that staying customer zero data retention (ZDR), review Anthropic's rules on replacing a user profile before creating, switching, or deleting anything.